# Member records in the Compliance API: role, seat and settings

Three activity types in the Compliance API feed (`GET /v1/compliance/activities`) describe changes to an individual member, each at a different level.

Membership and role share one type. `claude_user_role_updated` is written when a user's role within the organization changes, and equally when the user is added to or removed from the organization.

Seats are tracked apart from roles. `claude_user_seat_tier_updated` reports a member's seat tier moving from `previous_seat_tier` to `current_seat_tier`. Null has a meaning on each side: in the first field it shows that no seat was assigned before, and in the second it shows that the seat was removed.

Personal settings come under `claude_user_settings_updated`, which logs a user updating their own settings. Only changes to these fourteen are recorded:

- `account_advisor_memory_enabled`
- `analysis_tool_enabled`
- `artifacts_enabled`
- `claude_code_pr_steward_enabled`
- `claude_code_pr_steward_instructions`
- `claude_code_workflows_enabled`
- `cli_op_permissions_enabled`
- `conversation_preferences`
- `cowork_global_instructions`
- `enabled_saffron` (memory, when saved for one organization)
- `google_calendar_integration_enabled`
- `mcp_tools_enabled`
- `past_chat_search_enabled` (when saved for one organization)
- `web_search_enabled`

Older events may name other settings as well, so a reader of historical data should accept names outside this list.

One entry needs extra care. For `mcp_tools_enabled`, the `previous_value` and `current_value` can be null or left out, and whenever the activity's `organization_id` is null both are always null. Such an event shows that the setting changed without showing its old or new value.